Priya, a data engineer, opens the JavaScript orchestration script Claude wrote for her fact-checking job and wonders why the progress display sorts dozens of agents under tidy headings. She wants to rename those headings and move some agents from one group to another.

That grouping comes from two primitives in a Claude Code dynamic workflow script, which is a script that spawns subagents in the background. The `meta` export declares the workflow's name and its phases, and the progress UI groups agents under those phases. A `phase("...")` call marks which phase the agents that follow it belong to.

```javascript
export const meta = {name, description, phases}

phase("...")
```

To change the grouping, Priya edits the phases declared in `meta` and places each `phase("...")` call ahead of the agents that should appear under it.